**Why Opus 5 gets effort `high` when thinking is disabled**

With extended thinking turned off, Claude Code sends effort `high` to Opus 5 even if you chose a higher level, and it does the same for other models it knows refuse that combination. Versions before v2.1.251 passed your level through unchanged, and Opus 5 turned down each such request. Seeing the raw text `API Error: 400 output_config.effort 'xhigh' is not supported when thinking is disabled on this model. Use effort 'high' or below, or enable thinking.` points to a still older release: Claude Code showed the API's wording before v2.1.242.